**Pre-launch checklist: prompt caching for a desktop automation agent**

Use this list before shipping a Claude API agent that combines the computer use toolset, the bash tool and a large catalog of custom tools. Prompt caching reuses the request prefix (`tools` → `system` → `messages`) up to a breakpoint set with `cache_control`.

- [ ] **The breakpoint sits on the toolset entry.** Put `cache_control: {"type": "ephemeral"}` on the computer use toolset entry, where it takes effect after the toolset's definition. The browser use toolset works the same way. The field is not accepted inside a member's `configs` entry.

- [ ] **Each turn carries at most one marker on member blocks.** Within a batch action, markers on member `tool_use` or `tool_result` blocks all take effect at the end of the batch as a single breakpoint, yet each one counts toward the limit of four breakpoints per request.

- [ ] **Screenshot handling is deliberate.** Under computer use, whether screenshots are present affects the messages cache. A request that goes from no images to images, or back, invalidates that level.

- [ ] **The custom catalog loads on demand.** Tools marked with `defer_loading` stay outside the system-prompt prefix. When Claude finds one through the tool search tool, its definition is appended inline as a `tool_reference` block, and the prefix cache is preserved. Start with a small always-loaded set and cache that.

- [ ] **Bash gets no special treatment.** As a standard client tool it has no particular caching interaction, so there is nothing extra to configure.

- [ ] **Tool definitions stay fixed during a conversation.** Modifying them invalidates the entire cache, and on models with preserved thinking it can lead to a 400 error when later thinking blocks are sent back.